**Entry length in Claude Tag channel memory**

Channel memory is where Claude Tag keeps what a team asks @Claude to remember for a Slack channel. Its entries should be kept short, because long entries crowd out everything else. A compact brand voice rule, such as "headlines use sentence case", is a good fit. A complete style guide is not: link that document in the channel, or store it in a connected tool Claude can read.